# How the Claude Code managed settings endpoints are organized

The Claude API includes a set of beta organization endpoints for Claude Code managed settings. All of them share the path prefix `/v1/organizations/claude_code/managed_settings/`, and below that prefix sit three resources: `configuration`, `rbac_groups` and `rbac_group_default`. An RBAC Group is a group that an organization's members can belong to, and it can carry Claude Code managed settings of its own.

The `configuration` resource holds two organization-wide values: the Claude Code managed settings mode and the RBAC Group order. Get Claude Code Managed Settings Configuration reads both of them:

```
GET /v1/organizations/claude_code/managed_settings/configuration
```

Writing uses the same path with a different method. Update Claude Code Managed Settings Configuration can change the mode alone, the order alone, or the two together, and it applies the change in one atomic write:

```
POST /v1/organizations/claude_code/managed_settings/configuration
```

The `rbac_groups` resource answers a different question, namely which groups have Claude Code managed settings. The endpoint named List RBAC Group Claude Code Managed Settings returns those groups, and the group with the highest precedence comes first:

```
GET /v1/organizations/claude_code/managed_settings/rbac_groups
```

An administrator who wants the organization's mode therefore calls the `configuration` path, while one who wants the groups that have settings, ranked by precedence, calls the `rbac_groups` path.